On the help desk of a remote bookkeeping firm, Kofi fields calls about sound in the client portal's built-in meetings. One caller hears nothing, one cannot be heard, and one hears every sentence twice.

For these cases the partner-built Zoom plugin, found in Anthropic's `knowledge-work-plugins` GitHub repository, offers a short audio table in its Zoom Meeting SDK troubleshooting guide. When someone can't hear, the possible cause is that audio is not connected, and the solution is to join audio. When someone is silent because the user is muted, the step is to check the mute state. Echo may come from having no echo cancellation, and the guide's remedy is to use headphones.

Kofi turns this into three questions for callers: whether they have joined audio, whether they are muted, and whether they can switch to headphones.